# Code review: a script that finds telemetry destinations for a workspace

The script under review asks the Claude API which telemetry destinations cover one workspace, using `GET /v1/organizations/telemetry_destinations`:

```bash
curl -G https://api.anthropic.com/v1/organizations/telemetry_destinations \
    --data-urlencode "workspace_ids[]=$WORKSPACE_ID" \
    --data-urlencode "page=1" \
    -H 'anthropic-version: 2026-10-21' \
    -H "Authorization: Bearer $ANTHROPIC_API_KEY"
```

**Comment 1: `page` is not a page number.** The parameter takes an opaque cursor copied from an earlier response's `next_page`. For the first page, omit it entirely. On later requests, pass the cursor exactly as received.

**Comment 2: the filter itself is used correctly.** `workspace_ids[]` takes IDs of the form `wrkspc_...` and returns destinations that cover at least one of them. If the script later handles many workspaces, keep each request to 100 IDs or fewer.

**Comment 3: an empty result is ambiguous.** The author plans to report "no destination configured" when `data` is empty. A `$WORKSPACE_ID` that does not belong to this organization also matches nothing, not even a destination whose `workspaces.type` is `all`. The message should mention a wrong ID as a possible cause.

**Comment 4: skip the planned post-filter on `include`.** The author wants to discard results whose `include` list lacks the workspace. That would drop valid matches, since a destination also covers a workspace when its type is `all` or when its `exclude` list leaves the workspace out.

Revised first request:

```bash
curl -G https://api.anthropic.com/v1/organizations/telemetry_destinations \
    --data-urlencode "workspace_ids[]=$WORKSPACE_ID" \
    -H 'anthropic-version: 2026-10-21' \
    -H "Authorization: Bearer $ANTHROPIC_API_KEY"
```